**Hi! We're building a small recipe chatbot on Claude through Google Cloud, and we don't care which region handles the requests. We mostly want it to stay up. What should we put for region?**

Use `"global"`. The global endpoint is the recommended type on Claude Models on Google Cloud (Google managed), and it routes each request to any region that has capacity available. That suits an app like yours, where maximum availability is the goal and data residency (where requests get processed) is flexible.

```python
from anthropic import AnthropicVertex

client = AnthropicVertex(project_id="MY_PROJECT_ID", region="global")
```

The code uses the Python SDK. For a cURL request, the matching host is `aiplatform.googleapis.com`. Global also avoids the 10 percent premium that multi-region and regional endpoints carry on Claude 4.5 and later models.